For years, Kenji's laptops at a travel booking company have fetched a gateway credential with a one-line shell command set as `apiKeyHelper` in Claude Code's managed settings. He is retiring that settings file and is about to paste the same line into the web console.

The Enterprise Admin Console's replacement for `apiKeyHelper` is the **Helper script** field on the **Connection** page. It differs in one way that affects Kenji: it takes the path to a program, not a shell command. He needs a program that does the job of his one-liner, and he enters that program's path in the field.

The console names the program but doesn't deliver it, so Kenji still has to install it on each computer. Since fields on the **Desktop 3P** pages also apply to Claude Desktop, he checks that the value works there as well.